Ten sections are on offer to a firm or legal team asking for a draft AI usage policy. The first five are Scope, Permitted and prohibited uses, Approval and review, Disclosure, and Data handling. Numbers six through ten are Training and certification, Incidents and reporting, Enforcement, Review cadence and ownership, and Glossary. This numbered menu, introduced with the question "What should the AI policy cover?", is the scope checklist that Claude presents under the policy-starter skill, found in the ai-governance-legal plugin within Anthropic's claude-for-legal GitHub repository.